`tool_search_tool_search_result` and `tool_search_tool_result_error` are two content types that can appear inside a `tool_search_tool_result` block, where the Claude API's tool search tool reports on a search of deferred tools. The first means the search ran. Its `tool_references` array lists the discovered tools and is empty when nothing matched, which is not an error:

```json
{
  "type": "tool_search_tool_search_result",
  "tool_references": []
}
```

The second means the search failed during execution. Handling code should branch on `content.type` so that "no match" and "failure" take separate paths.